**Q: I put `list_issues` in `allowedTools` for my GitHub MCP server. Is the bare tool name what the Claude Agent SDK expects?**

It expects the full name. MCP tools follow the pattern `mcp__<server-name>__<tool-name>`, with double underscores between the parts. The `<server-name>` part is the name you registered the server under, such as its key in `mcpServers`.

For a server keyed `github`, the `list_issues` tool becomes `mcp__github__list_issues`:

```typescript
allowedTools: ["mcp__github__list_issues"]
```

MCP permission rules take these same full names. Two details change the server part: characters such as `.` and spaces are replaced by `_`, and a server provided by a plugin uses a plugin-scoped name starting with `plugin_`.